Withdrawing a search tool after an agent's research phase ends, or offering a formatting tool when the writing phase starts, need not invalidate the cached prompt prefix. Claude Platform allows tools to be offered or withdrawn during a conversation with no modification to the tools array, and so the cached prefix remains valid. The name of this feature is mid-conversation tool changes.